An account manager has worked with one customer for years, and her company's own records of the relationship matter as much as any outside data. She wants research on the account that takes both into consideration.

The deep research tools in the ZoomInfo plugin for Claude are meant for this. According to the plugin's listing in the Claude plugin marketplace, they go further than the search, enrichment and lookalike tools by blending ZoomInfo data with the user's own CRM (customer relationship management system), conversation history and other high-value data sources. Research done with them therefore draws on her side's information together with ZoomInfo's.

She needs a ZoomInfo account and can work in Claude Code or Claude Cowork. There she describes the go-to-market outcome she wants, and Claude selects the skill and tools that fit.